"The child bar sticks out past its parent. Is my tracing broken?" asks the developer of a newsletter-drafting agent on Claude Managed Agents. After he sends a writer's brief to the session, a short bar appears with a much longer one indented under it.

This layout is expected in OpenTelemetry traces of a session. Every Sessions API request gets a span, which records one step of a trace, and every agent turn gets an `anthropic.session.turn` span. A turn that a request starts is a child of that request's server span.

Here, calling `sessions.events.send` produces the short `anthropic.sessions.events.send` server span. The turn it starts can keep running after that span ends. To see how long the agent spent drafting, he reads the duration of the `anthropic.session.turn` span rather than the send span.